Three questions sit on the project form at a craft brewery chain before any new service goes live: who runs it, who sends the invoice, and how permissions are granted. A developer proposing an agent that plans taproom stock wants all three answers to point to the company's existing AWS account.

Claude Managed Agents on Amazon Bedrock gives those answers. It launched in beta on December 1, 2026. According to that launch, AWS operates the service, AWS bills the usage, and AWS IAM, the AWS access-management system, controls access.

On the form, the developer lists AWS as both operator and biller, and asks the cloud administrator to grant the stock-planning application its access through AWS IAM. The form should also record that the offering launched as a beta.